`SavedWorkflow` is Anthropic's example Python dataclass for a complete recorded demonstration that Claude can follow, shown in its May 13, 2026 guide to computer and browser use. It holds an `id`, a `name`, and `steps`, a list of `WorkflowStep` objects that each represent one captured action. It also has an optional AI-generated `description`, an optional `start_url`, `created_at`, and `usage_count`.

```python
@dataclass
class SavedWorkflow:
    id: str
    name: str                                # e.g. "Submit expense report"
    steps: list[WorkflowStep] = field(default_factory=list)
    description: Optional[str] = None        # AI-generated summary of the workflow
    start_url: Optional[str] = None
    created_at: float = 0.0
    usage_count: int = 0
```